**Q: I've built a few agents myself, so I'm curious: when Thomson Reuters went agent-first, what did it change, and what does it test Claude on?**

Thomson Reuters took the tools it used to offer as standalone software and taught an agent to use them. As of Anthropic's July 8, 2026 article, a single agent had access to hundreds of company tools simultaneously. The company treats this as a new way to deliver existing products rather than as a smarter chatbot. The shift also changed how it evaluated models. CTO Joel Hron put it this way: "Our big test for Claude is to really assess how good it is at making plans and using these tools effectively and correctly."